**Is there a way to make old sessions from Claude Desktop's Code tab expire? They seem to pile up indefinitely.**

Yes, with the Claude Code setting `desktopSessionCleanupPeriodDays`. It sets an age limit in days for transcripts of sessions you started or last continued in the Code tab. Without it, Claude Code keeps those transcripts at any age, apart from cases such as deleting a session in Claude Desktop.

The key belongs in user settings or managed settings. It takes a whole number with a minimum of `0`, and the default `0` means no age limit.

```json
{
  "desktopSessionCleanupPeriodDays": 90
}
```

For the limit to cover sessions the Code tab still lists, you need Claude Desktop v4.16336.0 or later. A transcript must also be older than `cleanupPeriodDays` before Claude Code deletes it.